Consider two applications on the Claude API. One sends a short fixed instruction followed by a large, different document on every call. The other has a long shared prefix that already hits the cache on most requests. Neither has much left to gain: the first lacks repeatable input, and the second has captured the saving. For both a mostly-payload workload and a well-cached one, the prompt-caching savings ceiling is small.